An `elst_` ID names the version of Anthropic's zero data retention (ZDR) eligibility list that you matched an end customer against, and it goes in `eligibility_list_id` when you mark that customer's user profile through the Claude API (beta `platform-efs-attestation-2026-11-05`). Anthropic can retire versions. A marking request that carries a retired version's ID returns a `400` error. Match the end customer against the newest version, then mark them with that version's ID.